**Where does the "Time matters here" sentence go for a Claude agent?**

*I assumed an instruction about speed belongs in the system prompt. Right?*

Not in the setup that Anthropic measured on the Claude API with Claude Opus 5.5. There, the sentence goes at the end of the task in the agent's first `user` message, separated from the task by a blank line, and the system prompt doesn't change. The first message's task text looks like this:

```text
<your task text>

Time matters here: do not spend time that can be avoided, and the earlier a correct result is obtained, the better.
```

If you run a multi-agent team, where a lead agent starts helper agents through a tool, the sentence also goes at the end of each helper's brief. It is paired with an elapsed-time clock such as `[elapsed 252s]`.